Telling Claude what to look for in a pull request, which findings deserve the Important label instead of Nit, and what to leave unreported is the tech lead's job. The instructions are organized as review passes, such as one for bugs and logic errors, one for security vulnerabilities, and one that checks the change for compliance with design principles, the `spec.md` spec and the `plan.md` implementation plan. All of this goes in one policy file at the root of the repository, named `REVIEW.md`.